**Troubleshooting Claude for nonprofits sign-up and pricing**

**Symptom: the organization was approved, but its existing Claude account still bills at full price.**
Approval from Goodstack, Anthropic's nonprofit verification partner, changes nothing on the bill until a second step is taken. On a Team plan, an owner applies nonprofit pricing while signed in under the email address that went through verification. When the verifier lacks the owner role, give them that role first. Enterprise customers resolve this through Anthropic's support team.

**Symptom: the discount link does not work.**
Check that approval has come through, then apply nonprofit pricing from the account that uses the verification email. If it still fails, clear the browser cache and retry in an incognito window, or contact support.

**Symptom: the Team plan option is greyed out.**
Confirm two things: that you are signed in to the correct account, and that you have admin permissions.

**Symptom: an earlier approval is no longer valid.**
Approvals can lapse. A person who had no Claude account under the verification email has 30 days from approval to create one, and missing that deadline means applying again. A team that is already on nonprofit pricing keeps it regardless of this deadline.

**Symptom: uncertainty about adding a colleague whose email address ends in a different domain.**
Mixed domains are acceptable, since the members of a Claude for nonprofits team do not all have to share one. Anthropic's guidance on allowed email domains explains the subject further.